Students on a coding-bootcamp platform submit projects, and an agent runs that code to give feedback. The platform's self-hosted Claude Managed Agents server runs on Docker Compose on a cloud machine, and the quickest storage setup looked like granting the machine's own identity access to the bucket.

That shortcut opens a hole. The bucket is the file store for the Files API, a preview feature on self-hosted servers, and it holds the contents of every file. The machine's identity is the host's cloud role, and code that runs in a session could take that role. With it, the code could reach every file, including other students' uploads. The server doesn't encrypt the store's contents, so encryption is up to the operator.

On Docker Compose, the bucket needs its own credential. The operator passes that credential to the server and doesn't use the host's cloud role for the bucket.